# Four misconceptions about the Access Transparency transparency log

Eligible Claude Platform customers who enable Access Transparency get a transparency log from Anthropic: a signed, append-only record of their Access Transparency events, currently in beta. Its state is summarized in checkpoints, which are short signed statements committing to every entry so far. New users often arrive with these assumptions.

**"The log exists as soon as the feature is switched on."**
Creation waits for the first Access Transparency event recorded for the organization after enablement. Before that moment, all transparency log endpoints answer `404`. Once the log exists, each event recorded for the organization is appended to it.

**"Only Anthropic's own software can read it."**
The log follows C2SP tlog-tiles, an open specification that serves a log as signed checkpoints plus static, cacheable tiles of hashes and entries. Tools written for that standard can parse the checkpoints, tiles and proofs, and a client can download hashes and work out every proof itself. Certificate Transparency and the Go module checksum database rest on the same transparency log technique.

**"When Anthropic rotates its signing key, my archived checkpoints become useless."**
In a planned rotation they keep verifying. The verifier keys endpoint lists the public keys that sign checkpoints. An incoming key joins that list ahead of its first signature, and the earlier keys are not removed from it.

**"Cryptographic proofs make this a certified control."**
Anthropic supplies the log for your information. It was not designed to satisfy a security, privacy or regulatory requirement, and it has not been certified against any. Judging whether it suits your own obligations is your responsibility.